Cowork is, in Anthropic's description, "the mode of Claude that goes beyond chat to delegate real, multi-step work." The wording defines Cowork by contrast with chat: the user delegates a piece of work that has several steps. Anthropic gives this definition when presenting its on-demand webinar "Cowork Workshop: Foundations", a one-hour, hands-on introduction from the company's Cowork team.